**Q: Need a working curl for a month of Claude API costs, by workspace and line item.**

This request uses the legacy Usage and Cost API, which supports Claude Console organizations. It covers January 1 to January 31, 2025, and groups by both workspace and description:

```bash
curl "https://api.anthropic.com/v1/organizations/cost_report?\
starting_at=2025-01-01T00:00:00Z&\
ending_at=2025-01-31T00:00:00Z&\
group_by[]=workspace_id&\
group_by[]=description" \
  -H "anthropic-version: 2026-10-21" \
  -H "x-api-key: $ANTHROPIC_ADMIN_KEY"
```

`starting_at` and `ending_at` set the range, and each grouping gets its own `group_by[]` parameter. The endpoint is part of the Admin API, so `$ANTHROPIC_ADMIN_KEY` must hold a suitable credential such as a Console Admin API key. Keys scoped to a single workspace don't work. Results come in daily buckets, with USD amounts as decimal strings in cents.